**Turning existing brand material into a design system**

A team that already has logos, fonts, guidelines, and good decks or code doesn't need to write a design system by hand for Claude Desktop on third-party (3P). Claude can draft a new folder from that material and say which assumptions it made and what is still missing. Collect the material in one folder, open a conversation from the home screen, and attach the folder through **Project or folder**. Typing `/` then lets you choose the **draft-design-system** skill, with a request such as "Draft a design system for Acme from the files in this folder." Design systems need Claude Desktop 5.11492.0 or later.